Even after offering bonuses for careful work, a data team supervisor keeps finding mislabeled records, and she cannot hire more people. Yash Tekriwal, Head of Education at the sales outreach platform Clay, described the same difficulty in Anthropic's case study. He called retaining and categorizing data accurately a major challenge, and said manual processes are time-consuming and prone to human error, "with accuracy rates often between 50-70% even with incentives for quality." In his view AI is better for these repetitive tasks, leaving humans to focus on more complex, creative work. He also said AI-powered tooling has been "a multiplicative force" for Clay at its size, because it helps people do more, at higher quality, with the same level of resources.